**How to Check a Zoom Webhook Service Against the Zoom Plugin's Guidance**

These steps apply to a service that receives Zoom webhooks (event notifications sent to the service's endpoint) and also calls the Zoom REST API. They follow the REST API troubleshooting guide in the Zoom plugin for Claude, part of Anthropic's knowledge-work-plugins repository on GitHub.

1. **Confirm that signatures are verified.** The guide tells webhook handlers to verify signatures. A handler that acts on incoming requests without that check does not meet the guidance.

2. **Confirm that `endpoint.url_validation` is handled.** In the same line as signature verification, the guide names `endpoint.url_validation` as something that the handler must deal with. Search the handler for that exact identifier.

3. **Ask what happens when an event arrives twice.** Zoom webhooks are described in the guide as at-least-once delivery, so a repeat of an event already received is possible. The guide's conclusion is to "design idempotent handlers." An idempotent handler leaves the system in the same state after a second copy of an event as it did after the first.

4. **Look at how the service's API calls treat an expired token.** When the service calls the REST API and gets back `Access token is expired`, the guide's fix is to refresh the token or request a new S2S token, where S2S stands for server-to-server.

The first three steps cover everything that the guide lists under its webhooks heading: signature verification, `endpoint.url_validation` and idempotency. The fourth comes from its heading on token expiry and scopes.